**Found the safety evals for Claude Opus 5. Is there a second doc covering the decisions about deploying it?**

No second document is needed. If you found the evaluations in the Claude Opus 5 system card, you already have the right file open, since that card records the deployment decisions for the model as well. Both subjects share one address: https://www.anthropic.com/claude-opus-5-system-card.

Lifecycle questions are handled elsewhere. Whether Claude Opus 5 is still offered and when it could retire belong to the "Model deprecations" page on Claude Platform, which covers every Claude model. For Claude Opus 5, the status is Active (legacy), with retirement not sooner than July 24, 2027.